**`networkPolicy.egress.mcpServers` and the authorization server**

`networkPolicy.egress.mcpServers` is a top-level value in the MCP tunnel Helm chart for Claude Enterprise. When the chart's egress policy is on and you add a route to an OAuth authorization server, this list also needs that server. The first entry ends the default rule that allows all pods in the release's namespace. If the list is empty when you add the authorization server, add your other servers too.